The Lindo AI extension for Claude, a plugin in the Claude marketplace from a website builder platform for agencies, provides ten tools. Its listing names them in this order:

- create_website
- create_page
- create_blog
- publish_blog
- list_websites
- create_client
- list_clients
- assign_website
- generate_magic_link
- allocate_credits

According to the listing, the extension lets users create websites, pages and blog posts with AI and manage clients and credits from within Claude.